Analysts using a market-briefing tool wait while long reports finish arriving from the Claude API, and the developer is ready to pay for speed. Fast mode is the paid option: it shortens the wait at extra cost.

A task's time breaks down approximately as:

> task time = calls × time to first token + output tokens ÷ output speed + everything else

Fast mode acts on the middle term. So does producing fewer output tokens, thinking included, and that route adds no cost. The developer should set fast mode's price beside its gain, then check whether trimmer reports move the same term without the extra spend. The same comparison applies to any paid latency lever.

Neither route is a win until measured on this workload with an eval confirming quality, because shorter output can change the answers. Which levers are available also differs by platform.